Suppose a large shared system prompt should still be in Claude's prompt cache when a user returns after 20 minutes. The plain marker `{"type": "ephemeral"}` won't cover that gap by itself, because its default lifetime is 5 minutes. A Claude API request can ask for a one-hour lifetime by extending the marker on the block:

```json
"system": [
  {"type": "text", "text": "<large shared prompt>", "cache_control": {"type": "ephemeral", "ttl": "1h"}}
]
```

The addition that changes the lifetime is `"ttl": "1h"`.